Validation comes before use when a Zoom Team Chat integration handles a webhook payload. The data that arrives in the webhook request counts as untrusted input, so its fields should be validated before the integration does anything with them. That recommendation appears under the Webhooks heading of "Security Best Practices", a page in the team-chat skill of the partner-built Zoom plugin in the GitHub repository anthropics/knowledge-work-plugins.